A science-class video tool has Claude run code to render short animations, diagrams and tone samples for lessons. Teachers like knowing where their media came from, so the developer considers building a small system that stamps and signs each output.

Claude Platform attaches a signed credential already. On the Claude API, supported image, video and audio files that Claude produces with the code execution tool carry signed C2PA Content Credentials when they are downloaded through the Files API, and files created by skills are included. The app takes the `file_id` from the `bash_code_execution_tool_result` block of the Messages response and downloads as usual, here in Python:

```python
file_content = client.files.download(file_id)
```

The behavior covers supported image, video and audio files on the Claude API, so the developer should not assume that every file the tool writes has a credential.